Right after its listening loop, a moving company's trial script prints "quote ready". Sometimes the line appears although the estimating agent has produced no quote, and the developer wants to know what leaving the loop really proves.

In the `ant` CLI's interactive session loop for Claude Managed Agents (beta), which needs `ant` 2.14.1 or later and `jq`, one branch ends the reading:

```sh
case $(jq -r .type <<<"$event") in
  session.status_idle|session.status_terminated) break ;;
esac
```

It fires on `session.status_terminated` or on the very first `session.status_idle`. That includes an idle session that is waiting on the user, marked by `stop_reason.type: requires_action`, such as a call paused for approval. Leaving the loop therefore doesn't show that the work is done. A paused call can be answered with `ant beta:sessions connect`. This simple exit suits interactive exploration and demos, and application code that reacts to tool events belongs in the SDK.